Wages at a small dental lab go out mid-month, and the owner worries that the account will not cover them if clients pay slowly.

The payroll crunch flag in the cash-flow-snapshot skill, from Anthropic's small-business plugin, addresses that worry. It takes the opening balance, adds inflows, subtracts outflows, and compares the low-band cash on hand (the pessimistic end of the forecast range) just before payday with the payroll amount. The skill's own example reads: "Payroll (USD 22,000) hits April 15. Opening balance USD 31,000 on April 1, plus inflows, minus outflows, puts low-band cash on hand April 14 at USD 19,200. Shortfall risk: USD 2,800."

This flag needs a sourced opening balance. The skill tells Claude never to assume one; if nobody knows the balance, cash-on-hand is dropped from the risk flags.